Cursor, as co-founder Michael Truell describes it, looks like "asking a bunch of helpers to go and build parts of your software." He told Anthropic that building software long meant spelling everything out exactly, because computers couldn't fill in the gaps, and that it is now starting to feel like working with a human colleague. Truell added that people with no engineering background at all can build their own internal tools, purpose-built for their workflow.